The new Claude experience is the version of Claude in which the message box no longer shows "Chat" and "Cowork" options. In it, what Claude Cowork does (handling complex, multi-step tasks on paid plans) is available from any conversation, and the tasks run in the cloud. One condition remains: a task that uses files or apps on the user's computer needs Claude Desktop to be open.